`output_tokens_details` is the object inside a Claude API response's `usage` that holds `thinking_tokens`, the number of output tokens spent on Claude's thinking. In a streaming response, this object is delivered only in the final `message_delta` event. Earlier events in the stream don't carry it. The object has this shape:

```json
"output_tokens_details": {
  "thinking_tokens": 163
}
```